**`reply_mode` where no value fits**

`reply_mode` normally lives on a Slack channel and tells Claude how to take part there. Some channels can't store any reply mode, a group that can include a channel stored under an Enterprise Grid's ID. For such a channel, the Claude Tag API returns `400` for every value other than `null`, while `null` makes no change. The channel keeps the mode that people choose in Slack. The API is in beta, and only Claude Enterprise organizations have access.